# Briefing: Language Rules in the `k12-check-for-understanding` Skill

Anthropic's `k12-check-for-understanding` skill, found in the anthropics/k12-teacher-skills repository, produces a short formative math check and a teacher guide. Its instructions control the wording Claude uses about students and about its own work.

**Students are described in asset-based language.** The rule covers both output files and every chat message. Eight words are banned: "weak," "fragile," "can't," "behind," "deficient," "low," "struggling" and "failing." The replacement is specificity, not euphemism, as in this pair from the skill:

- Not: "fragile understanding of denominators"
- Instead: "treats the denominator as a count of parts rather than the size of each part"

**Progress is reported in a teacher's words.** Claude is told to keep the teacher posted in a sentence or two, naming the topic, the grade, what students will be asked to do and what the teacher is getting. The machinery stays hidden in every message, including progress notes. That covers steps, lookups and connectors, learning components, the checks that are run, file names and formats. The skill contrasts two updates:

- Use: "I'll ground this in the standard and the common errors for it, then build the check and a guide for reading responses"
- Avoid: "Reading the math build guidance required by Step 0."

**The skill goes unnamed outside math.** Its scope is arithmetic, fractions, ratio and proportion, geometry, algebra, functions, statistics and probability, calculus and CCSS-M codes. When a teacher asks about ELA, science or social studies, Claude is to put the skill aside, help normally and not name it. When the subject is ambiguous, the instruction is to ask during Step 1, the clarifying step.